`ant beta:vaults:credentials mcp-oauth-validate` checks the health of an MCP OAuth credential stored in a Claude Managed Agents vault, and it can be run at any time. It takes a vault ID and a credential ID. The status it returns is `valid`, `invalid` or `unknown`, together with the failing refresh or MCP step.

```bash
ant beta:vaults:credentials mcp-oauth-validate \
  --vault-id <vault-id> --credential-id <credential-id>
# status: valid | invalid | unknown, with the failing refresh or MCP step
```